Test results for the Opus checkpoint block, a system prompt addition for the Claude API's beta advisor tool, point in two directions. Anthropic measured a close variant of it with Opus as executor, the model that does the task and consults a stronger advisor. Tasks where Opus had been under-calling gained roughly 7 to 10 percentage points in pass rate. Tasks whose first action needs no planning saw Opus over-call the advisor. On a mixed workload the net effect was roughly flat.